Kwame manages the laptop fleet at an architecture software company. The cloud team reports that the new company sign-in service for Claude Code is up, yet developers who run `/login` can't reach it. The server side looks healthy, so the ticket comes to him.

A running Claude apps gateway isn't reachable from Claude Code's `/login` until the gateway URL is on each developer's machine. The URL gets there through managed settings, which Kwame deploys to each device via MDM (mobile device management). He must push the full managed settings snippet for the gateway, and it includes three items:

* `forceLoginMethod`
* `forceLoginGatewayUrl`
* the `parentSettingsBehavior: "merge"` opt-in

In the Google Cloud example deployment this is the final step, after the gateway is deployed on Cloud Run or GKE. Kwame adds the full snippet to his MDM and rolls it out to every developer device.